Two engineers estimating a warehouse inventory agent disagree about the workload. One expects that once Claude can issue terminal commands, Anthropic will also host the shell, stop stuck jobs and filter out dangerous requests. The other has budgeted time to build all of that.

The second engineer is right about the Claude API's bash tool (`bash_20250124`). It is a client tool, so Claude does not run anything itself. Claude's part is determining which command to run, which it returns in a `tool_use` block. Everything else belongs to the application:

- the shell process that executes the command,
- the timeout that handles a command that hangs,
- the safety checks on what gets executed.

The inventory agent therefore needs its own long-lived bash process, its own deadline logic and its own validation, and it sends each command's output back to Claude in a `tool_result` block.